**The column doesn't add up**

A reader totals the per-change seconds in a Claude API latency report and gets a number that differs from the result's improvement over the current setup. That mismatch is expected. Every line came from removing just that one change from the result while leaving the rest switched on, and changes affect each other's impact. The overall gain and the individual lines therefore answer separate questions. Each of those lines is a kept change's share in a measured latency search, and shares carry no obligation to sum to the whole gain.